A technical writer is compiling a glossary for her team's internal integration guide. She has hit an object name that sounds as if it might mean a whole list, and she wants to define it correctly for new colleagues.

The name is `PermissionListResponse`, from the Claude Compliance API reference for role permissions. That reference describes the object in five words: "Permission granted by a role." The description is singular, so her glossary entry should define it as a permission that a role grants, despite the word "List" in the name.

She can add where readers meet it. The object is documented alongside List Compliance Role Permissions, the endpoint at `GET /v1/compliance/organizations/{org_uuid}/roles/{role_id}/permissions`. Her finished entry reads: `PermissionListResponse` is the Compliance API object for a permission granted by a role.